**Q: Why does my research agent repeat lookups it already did? It started after the upgrade to Claude Sonnet 5.6. We use `clear_tool_uses_20250919`.**

That context-editing strategy clears old tool results from the conversation. Claude 5.5 and earlier models get a warning before the clearing happens, but Claude Sonnet 5.6 gets none. Once the results are gone, Claude Sonnet 5.6 might fetch them again, which matches what you're seeing.

Watch for a second risk too: the model can make up values that were cleared. That applies to both Claude Sonnet 5.5 and Claude Sonnet 5.6, so rolling back doesn't remove it. Check that your agent keeps the tool results it needs for later steps.